Logs from a podcast-transcript summarizer written in Go say only "Claude call failed." The maintainer considers parsing the error text with a regular expression to dig out an identifier for support.

The SDK error already holds it. When the Claude API returns an error response, the Go SDK gives a `*anthropic.Error` whose `RequestID` carries the request ID:

```go
var apierr *anthropic.Error
if errors.As(err, &apierr) {
    log.Println("request ID:", apierr.RequestID)
}
```

Each SDK spells the name its own way. Python and Ruby errors use `request_id`, TypeScript uses `requestID`, and C# uses `RequestID` like Go. Java exposes `requestId()`, PHP `getRequestID()`, and Rust `request_id()`. This applies to error responses; for a request that succeeds, the ID is read from the response.